The Weekly Metrics Check, as the metrics-review skill in Anthropic's product-management plugin describes it, is a 15-30 minute meeting for the product manager and maybe the engineering lead. It exists to catch issues quickly, monitor experiments and stay in touch with product health. The agenda covers the current value and week-over-week change of the North Star metric (the top of the metrics hierarchy), notable movements in L1 health indicators, active experiments with their results and statistical significance, anomalies, and monitoring alerts. If something looks off, the action is to investigate; otherwise, note it and move on.